The `Anthropic` constructor, `copy()` and `with_options()` in the Python `anthropic` SDK v2 for the Claude API each allow at most one of `api_key`, `auth_token`, `credentials`, `config` and `profile` per call. A second one raises `ValueError`, though an argument equal to `None` isn't counted.

```python
client = Anthropic(api_key=key, auth_token=token)  # v2: ValueError
```

Version 1 raised `TypeError`, and only when two of `credentials`, `config` and `profile` were combined. Platform clients follow their own rules: `AnthropicAWS` accepts `auth_token` beside `api_key` with no error and sends the key.